Clients should be able to make effective use of what already exists without building and maintaining much on their own, and they should also get help creating highly specific tools and products when ready-made options fall short. To serve both aims, one AI-native engineering firm looks closely at what Claude offers off the shelf and examines which needs call for deep customization. The firm is Blank Metal, and this account of its goal was given to Anthropic by Elli Rader, its Chief Revenue Officer.